Valuation multiples and the move in the price target are both candidates for a chart in the valuation pages of an earnings update report. One option plots bands for P/E or EV/EBITDA, and the other walks the price target from old → new. Only 1-2 charts are embedded there. In the report-structure template of the earnings-analysis skill (earnings-reviewer plugin, anthropics/financial-services on GitHub), these are Chart 9 and Chart 10 on pages 8-10.